Tomás wrote a build step that uploads his team's zipped plugin collection for checking and passes whenever the HTTP call succeeds. One day a zip that held no usable marketplace went through, and the build stayed green.

His script calls Validate Plugin Marketplace Archive (`POST /v1/organizations/plugin_marketplaces/validate_archive`) in the Plugins API for Claude Enterprise organizations. That endpoint reports an archive it cannot read as a marketplace instead of refusing it. The response is still a report, with `valid: false`. The build step therefore has to read the response body and fail on that field.

The same report gives him three other answers: whether `marketplace.json`, the file that declares the marketplace's plugins, is well-formed; which plugins a synchronization into claude.ai would skip, and why; and which plugins have warnings.